A hard-coded five-minute sleep is how a developer at a ticketing company handles every 503 while connecting a bucket for a venue-support assistant. One of those responses carries `authorization_check_unavailable`.

That error states its own wait time. On the Claude Admin API's attach request for External Storage (customer-owned storage, Enterprise Frontier Safeguards beta), a 503 with `error.details.error_code` set to `authorization_check_unavailable` means Anthropic's approval couldn't be checked at that moment. Nothing changed. The response includes a `Retry-After` header, so she waits that many seconds and sends the identical request again.

The same handling belongs on her earlier calls, because registering a bucket and activating it can return this code too, as well as `grant_required`. Those steps involve no workspace, so their message concerns the organization's approval, not a workspace's.